Need to know which of your organizations and workspaces already keep a record of access to covered data by Anthropic personnel? Ask your Anthropic account team. The question is useful while planning Enterprise Frontier Safeguards (EFS), the Claude Platform beta, because this record-keeping can't be disabled after it starts. The feature to ask about by name is Access Transparency.